# Lab: watch the active credential change

In this exercise you use the `ant` CLI for Claude Platform on your own machine. You need access to two workspaces and a shell where `ANTHROPIC_API_KEY` and `ANTHROPIC_AUTH_TOKEN` are both unset.

**Step 1: record a baseline.** Run `ant auth login`, then `ant auth status`. Under the `default` profile, expect rows of this shape:

```text
Config dir:      ~/.config/anthropic
Profile config:  ~/.config/anthropic/configs/default.json
Credentials:     ~/.config/anthropic/credentials/default.json

  (active) * Profile (user_oauth) [via active_config]       sk-ant-oat01-EXA...
  (active) * Workspace                                      wrkspc_01... (Engineering)
```

The configuration directory's default is OS-specific. The name in parentheses is your workspace's name, and the token prefix is `sk-ant-oat01-`.

**Step 2: add the second workspace.** An interactive token can't span two workspaces, so each one gets its own profile, meaning a named, stored sign-in.

```bash
ant auth login --profile other-ws
```

Pick the other workspace in the browser, or add `--workspace-id` to skip the picker. Run `ant auth status` again. *What is active now?* It's `other-ws`, because a sign-in that names a profile activates it.

**Step 3: go home.**

```bash
ant profile activate default
```

Skip this step and any command that names no profile keeps using `other-ws`.

**Step 4: shadow the profile.**

```bash
export ANTHROPIC_API_KEY=sk-ant-api03-...
ant models list
```

*Which credential did the request use?* It used the key. An API key or `ANTHROPIC_AUTH_TOKEN` in the environment takes precedence over the active profile, and `ant` writes a note to stderr saying so. Find that note in your terminal.

**Cleanup.** Run `unset ANTHROPIC_API_KEY`, then check the `(active)` rows once more.